A dental office manager named Kofi wants something to happen every time a patient fills in a form, including on weekends when nobody is talking to Claude. His worry is that anything set up in a conversation stops once he closes the window.

According to the Zapier connector's listing in the Claude marketplace, it does not stop. A Zapier automation is called a Zap, and a Zap keeps running after the chat ends. It starts in one of three ways: from an event trigger, which fires when something happens in an app; from a schedule; or from a webhook. For Kofi's case, an event trigger on the form submission fits, and the Zap goes on working whether or not he has a Claude chat open.